The team behind a hotel booking assistant moved its Claude Platform workspace to a new Amazon S3 bucket this morning. Objects have started to appear there, and an engineer takes that as proof that the old bucket can be torn down.

It proves less than it seems to. With customer-owned storage for Enterprise Frontier Safeguards (EFS), a beta feature that writes Sealed Safety Data to the customer's own bucket, a move doesn't take effect right away. New Sealed Safety Data can keep going to the old bucket for a while, even after objects arrive in the new one. Removing the old bucket early, or removing Anthropic's access to it early, can lose new data.

The team therefore keeps both the old bucket and Anthropic's access until everything in the bucket is past the retention period and the bucket is no longer listed under **Storage destinations** in the Claude Console.